Claude Models on Google Cloud (Google managed) carries a specific caution for companies accepting the terms that let them offer zero data retention (ZDR) to end customers, meaning their own customers. On this platform, the acceptance can also give ZDR to a whole linked Google Cloud project. Since only eligible business customers may be offered ZDR on the covered models, the guidance "Keep ZDR off a Google Cloud project" is relevant before an admin accepts.